**Bulk jobs on the project tag endpoints**

The project tag endpoints of the Claude Admin API (beta) work one item at a time: each request names one project or adds one value. A bulk job therefore sends as many requests as it has projects to tag and values to add. All of them count toward the organization's Admin API rate limit, which the job's plan needs to allow for.